**Q: A coworker has "Add from GitHub" in their Claude chat menu and I don't. Why?**

Most likely your GitHub account isn't connected to Claude yet. The **Add from GitHub** option shows up in a chat only once that connection exists. To set it up:

1. Open the GitHub integration's page in Claude at https://claude.ai/customize/connectors/integration-github.
2. Select **Connect** or **Add**. The page displays one of those two labels for GitHub, so use whichever you see.

Afterward, reopen the **+** menu in your chat. On Team and Enterprise plans, connecting is possible only while GitHub is turned on for your organization. If the page won't open or won't let you connect, ask whoever manages your organization's settings to enable it in **Organization settings > Connectors**.